**Unit tests for a Claude Opus 5.5 request-cost function in Python**

The function under test prices the `usage` object of a Claude API response at the list prices of `claude-opus-5-5`. Another model needs its own three prices.

```python
from types import SimpleNamespace as NS

INPUT_PER_MTOK = 4.00
CACHE_READ_PER_MTOK = 0.20
OUTPUT_PER_MTOK = 20.00

def request_cost(usage):
    cache_writes = usage.cache_creation
    writes_1h = cache_writes.ephemeral_1h_input_tokens if cache_writes else 0
    writes_5m = cache_writes.ephemeral_5m_input_tokens if cache_writes else 0
    return (
        usage.input_tokens * INPUT_PER_MTOK
        + writes_1h * INPUT_PER_MTOK * 2.0
        + writes_5m * INPUT_PER_MTOK * 1.25
        + (usage.cache_read_input_tokens or 0) * CACHE_READ_PER_MTOK
        + usage.output_tokens * OUTPUT_PER_MTOK
    ) / 1_000_000

def test_all_five_counts():
    usage = NS(input_tokens=1000, output_tokens=500,
               cache_read_input_tokens=50000,
               cache_creation=NS(ephemeral_1h_input_tokens=2000,
                                 ephemeral_5m_input_tokens=4000))
    assert round(request_cost(usage), 6) == 0.06

def test_empty_cache_fields():
    usage = NS(input_tokens=1000, output_tokens=500,
               cache_read_input_tokens=None, cache_creation=None)
    assert round(request_cost(usage), 6) == 0.014
```

The first test separates the two cache durations. Prompt-cache writes appear under `usage.cache_creation`, where `ephemeral_1h_input_tokens` bill at 2x the input price and `ephemeral_5m_input_tokens` at 1.25x. Here that gives $0.016 for the 1-hour writes and $0.020 for the 5-minute writes, so a function that swaps the multipliers fails.

The second test exercises the guards. Both `if cache_writes else 0` and `or 0` turn an empty value into zero tokens instead of raising an error.

These tests do not cover requests that enable the advisor tool (a beta feature that lets a model consult another model) or compaction. For those requests some tokens are reported only in `usage.iterations`, so the top-level fields that this function reads are incomplete. That path needs separate code that sums across `usage.iterations` and prices each `advisor_message` entry at the advisor model's rates.